**Turning on `fallbacks: "default"`**

`fallbacks: "default"` opts a Claude Sonnet 5.6 request in to default fallback, where the refusal category decides which model retries. Send it with the `server-side-fallback-2026-07-01` beta header. The feature is in beta on the platforms that support server-side fallback.

```json
{
  "fallbacks": "default"
}
```

One condition remains: the fallback model has to accept the request too. Claude Sonnet 5, for instance, doesn't accept mid-conversation tool changes.